`GITHUB_TOKEN`, set in the `.env` file of the Sentry autofix quickstart (anthropics/claude-quickstarts), is a fine-grained GitHub token limited to the one repository being fixed. It has Contents at read and write and Pull requests at read and write, while Workflows stays at no access. With that setting GitHub itself rejects any push that adds or edits a workflow file. One risk remains: CI that runs on every pushed branch will run the agent's branch as well, before review, so secrets should be kept out of reach of push-triggered workflows.